**Listing in the Spend Limits API: members and requests side by side**

Two of the eight endpoints in the Claude Enterprise Spend Limits API return lists, and they share their paging mechanics.

`GET /v1/organizations/spend_limits/effective` answers "what limit applies to each person?" Its response is an object whose `data` array has a row for every current member. A row identifies its member twice: through `scope`, and through an `actor` object.

```json
"actor": {
  "type": "user_actor",
  "user_id": "user_01AbCdEfGh",
  "name": "Jane Smith",
  "email_address": "jane@example.com",
  "deleted": false
}
```

`GET /v1/organizations/spend_limit_increase_requests` answers "who has asked for more?" It lists members' requests for a higher spend limit.

Each endpoint returns at most `limit` rows per call, together with a `next_page` cursor that looks like `"page_..."`. The cursor is opaque: a client passes it back as the `page` parameter exactly as received and never parses or edits it. A `next_page` of `null` marks the last page. The SDK and the `ant` CLI fetch later pages automatically, so there `limit` sets the page size and not the total.

Filters that take several values repeat the parameter name with `[]`, as in `user_ids[]=user_01AbCdEfGh&user_ids[]=user_01JkLmNoPq`.

The two lists also draw on one rate limit. An organization gets 60 requests per minute across all eight endpoints, so paging through members and requests at the same time uses a single allowance, along with any approve, deny, set or delete calls. Requests beyond it return 429 Too Many Requests.